**Q: I launch Claude Code with `--add-dir ./shared`, and that folder has its own settings enabling a plugin. Since I passed it on the command line, it should beat my other settings, right?**

It's the opposite: `--add-dir` has the lowest precedence of the six sources for `enabledPlugins`, the setting that says which plugins are on. An entry in the added directory's `.claude/settings.json` or `.claude/settings.local.json` applies to that session only, and every other source (user, project, local, the `--settings` flag, managed) overrides it.

The entry can also be skipped until you save trust for the directory, a check that requires Claude Code v2.1.319 or later. Answering the `--add-dir` prompt doesn't save trust. Start a session in the directory and accept the workspace trust dialog.